**Glossary: terms for failed prefix checks on the Claude API**

**Prefix check.** The comparison, run by Claude models with preserved thinking, between what precedes a returned thinking block (`system`, `tools`, earlier messages) and what preceded it when Claude produced it.

**`thinking-binding-controls-2026-08-01`.** The beta header for controlling and observing failures. It contributes one request setting and one response array, defined next.

**`prefix_mismatch_behavior`.** The setting, located at `thinking.block_binding.prefix_mismatch_behavior`.
- `"error"`: a 400 response that names the first invalid block.
- `"drop_block"`: the invalid blocks are removed and the request goes through.
- Unset or `null`: the model determines the result. Claude Opus 5.6 returns a 400 error, whereas Claude Opus 5.5 may return a 400 error or none. Message Batches API items are an exception: they get no error, and the API can drop the failing blocks.

**`input_transformations`.** The response array. Logging it on every production response, with the header sent and the setting unset, exposes failing blocks that drew no error. The model's input is the same with or without the header.

**`thinking_mismatch_allowed`.** The entry type for a block that failed the check and still reached Claude. Every such block has its own entry:

```json
{
  "type": "thinking_mismatch_allowed",
  "path": "messages.1.content.0",
  "reason": "prefix_binding_mismatch"
}
```

**`bound to a different conversation`.** The phrase in the 400 error for a failing block. In a test that breaks the check deliberately, it signals the error case, while a 200 carrying `thinking_mismatch_allowed` entries signals the no-error case. Either outcome describes that single request and no later one, so code should be ready for both.